Sometimes the messages you lined up while Claude was working in Claude Code are urgent and shouldn't wait for running tool calls or the turn to finish. One key press pushes them out immediately, and any unsent draft in the input box takes its place in the queue after them. That key is `Ctrl+Enter`, available from Claude Code v2.1.275 onward. It has a narrower effect in shell mode (input starting with `!`), where pressing it does nothing more than add your command to the queue. If your terminal doesn't report extended keys, use `Ctrl+X Ctrl+S` instead.